Getting the parent-child structure right in an Anthropic SDK trace starts with where the call is made. SDK spans nest under your application's spans when you call the SDK from inside one of them. If nesting still fails, either there or between a tool's spans and the SDK's tool span, review how the OpenTelemetry tracer provider was set up. Go has an additional rule for tools run by the tool runner: start each span that the tool creates from the value the runner passes in, `ctx`.